A floral-shop inventory assistant wants to keep florists working through Mother's Day week, even if a shop's charge gets refused. The developer plans to absorb those requests as a goodwill gesture.

Claude Platform OAuth linked billing (beta) normally allows this. The app sends the refused request again as its operator service account, the account it authenticates as, with `bill_to: "self"` in `billing_policy`, and the developer's organization pays.

This developer's organization, however, is one that Anthropic has limited to billing customers, and such an organization can't pay for requests itself. A request that bills no customer comes back as 403 `linked_billing_required`. The answer to that error is to send the request as one that the customer pays for: set `bill_to: "user_profile"` in `billing_policy` and put the profile ID in the `anthropic-user-profile-id` header, or use the customer's access token. The goodwill plan can't run through self-billing.